The device-code flow is the default Entra ID sign-in flow in Claude Desktop on 3P with Microsoft Foundry. It applies when `inferenceFoundryAuthFlow` is unset or set to `device-code`. After the user clicks **Sign in with Microsoft**, the app displays a short verification code and opens the Microsoft sign-in page in the default browser. The user enters the code on that page and approves access.